# The Chain of Thinking Blocks

On Claude API models with preserved thinking, the `signature` on a `thinking` block records the conversation that came before it and the previous thinking block. The blocks therefore form a chain, and the API's chain check looks at whether the blocks sent back still link up.

Suppose a conversation produced thinking blocks A, B, C, D and E, and a client replays only some of them, leaving everything else in the request intact.

| Replayed | Shape | Result |
|---|---|---|
| C, D, E | dropped from the front | contiguous window |
| A, B, C | dropped from the back | contiguous window |
| A, B, D, E | hole in the middle | `predecessor_missing` |
| A, C, B, D, E | order changed | `predecessor_reordered` |

A partial replay has to be an unbroken run of the original sequence. For the hole in the third row, the API's diagnosis header reads `kind=predecessor_missing; pattern=not_applicable`, and `prefix_diff.py`, a script that compares a pair of requests, prints `! messages[i] re-sent with a different set of thinking blocks`.

Retry logic is one known origin of such holes. A client strips thinking blocks, retries, and keeps no note of what it removed, so later requests do not repeat the same strip. When a strip is forced, it must be deterministic and recorded, which lets every later request reproduce it identically.

Altering a block is a different failure from removing it. If the text of a replayed block has been truncated, summarized, re-wrapped or reformatted, the API returns its own 400 error saying that the block "cannot be modified". This case is called `thinking_modified`, and the script reports `! the thinking text of the block in messages[i] differs`. Each block that is kept must go back byte for byte as the API returned it.